**From handwritten notes to plain text**

A student with an image of handwritten class notes can get them back as typed text by sending it to Claude. In one Claude Cookbook example, `claude-opus-5-5` was called through the Anthropic Python SDK with a PNG of school notes on cells and tissues plus this text block:

```python
{"type": "text", "text": "Transcribe this text. Only output the text and nothing else."}
```

Numbered items and line breaks appeared in the plain-text reply. The example belongs to the handwritten text portion of the recipe "How to transcribe documents with Claude".